A `503` carrying `x-should-retry: true` can appear when a Claude Enterprise administrator's script updates one Plugin's installation settings in parallel, for example for several RBAC Groups at once. The server processes simultaneous writes for the same Plugin in sequence, and some may get that response without being applied. Resending such a write after a pause of a second or two is safe. The recommended practice for the Claude Plugins API's Set Plugin Installation Setting endpoint is to send each Plugin's writes one by one.